**A Claude plugin for HR, payroll, time, attendance and reporting information**

HR administrators who handle HR, payroll, time, attendance and reporting information in Paycor are the intended audience of one plugin in the Claude marketplace. According to the plugin's listing, working with those five areas through Claude is faster and more intuitive for them. The plugin making this offer is Paycor WISE Assistant, which brings Paycor's AI-powered assistant into Claude.